**Is it safe to size a replayed conversation with the token counter if some old reasoning no longer matches?**

That depends on the mismatch mode. On Claude models with preserved thinking, such as Claude Fable 5.1 and Claude Haiku 5.5, each `thinking` block's `signature` binds it to the conversation that produced it. `/v1/messages/count_tokens` applies the same conversation check to replayed blocks that `/v1/messages` does.

With `thinking.block_binding.prefix_mismatch_behavior` set to `"error"`, the count call returns the same 400, along with the `anthropic-thinking-prefix-mismatch` diagnosis header when that is present. Anthropic has not published that header, so don't depend on it. With `"drop_block"`, you get a 200, and the total excludes the dropped block.